A tester writing arithmetic questions for a claims assistant needs rules that turn a damaged car into a payment amount. He finds them in the payout calculation section of the sample Acme Insurance manual, `cost_optimization/assets/policy_manual.md` in the `claude-cookbooks` repository, where every rule is made up.

The deductible comes off the gross covered loss before payment and applies per occurrence. It is waived in three cases, for example when the Full Glass endorsement applies to a glass-only loss. Actual Cash Value (ACV) is defined as replacement cost minus depreciation, using at least three comparable vehicles.

Two tables supply further numbers. The depreciation table covers wear parts: batteries lose 20% per year of age, up to 80%. The labor table caps hourly rates by region unless a supervisor overrides them: body labor is $78/hr in Region 1, $62/hr in Region 2 and $54/hr in Region 3.